**If I pin three tools and the MCP server later offers five, does the API merge in the extra two?**

No merging happens. Once an `mcp_toolset` carries a pinned `tools` array, the Claude API stops asking that server for its tools, and the toolset contains exactly the entries you supplied. Since no query is made, the response includes no `mcp_tool_listing` block (the record of a server's returned tools) for that server either.

Your settings still count: `default_config` and the per-tool `configs` are applied to the pinned entries, so a pinned tool set to `"enabled": false` stays disabled. Pinning is a beta part of the MCP connector and works under the `mcp-client-2026-09-15` or `mcp-client-2026-11-21` header.